Getting PR Steward, the Claude Code feature that pushes fixes to GitHub pull requests, off a bot's pull requests takes two separate actions. For a pull request it is already working on, marked by the `claude-pr-steward-watching` label, take the label off or post this comment:

```
@claude stop
```

For pull requests it hasn't started on yet, edit the front matter of `.claude/skills/steward/SKILL.md` on the default branch and take the bot's entry, such as `"bot:renovate"`, out of the `bot_authors` list. Allow as long as five minutes for that change. Editing the list alone leaves labeled pull requests running.